**Q: Reviewing the metadata schema for the clinical-trial-protocol skill in anthropics/healthcare. I take it every key under `discovery_clarifications` has to be filled in before the protocol work starts?**

No. `discovery_clarifications`, an object in `waypoints/intervention_metadata.json`, records answers to the optional discovery questions of Step 2.6, which Claude asks only when it needs clarity. The skill tells Claude to include just the fields that were actually clarified through those questions. If no additional questions were asked, the object can be omitted or left empty as `{}`.

It can hold five fields: `phase` (for drugs, e.g., Phase 1, Phase 2, Phase 3), `setting` (e.g., hospital, home, ambulatory), `mechanism` (e.g., checkpoint inhibitor, electrical stimulation), `comparator` (e.g., placebo, standard of care, active control) and `additional_details` for any other clarifications.